Three candidates are competing to route support mail at an audiobook subscription service: the existing keyword rules and two prompts for `claude-haiku-5-5` on the Claude API. So far the developer has compared them by reading a few results over lunch.

Fixed thresholds give a better basis. For a Claude ticket-routing evaluation, a sample accuracy threshold is 95 percent out of 100 tests, where a test passes when the predicted intent matches the actual intent. A sample cost threshold is a 50 percent reduction in cost per classification, on average across 100 tests, from the current routing method, which here means the keyword rules. These figures are examples. With thresholds set, the service can tell at scale, empirically and impartially, which method is best and what might need to change to fit its requirements.